**Is Claude Sonnet 5.5 still the latest Sonnet? I'm about to start a project on it.**

No, Claude Sonnet 5.6 is now the current Sonnet model. Claude Sonnet 5.5, released on September 28, 2026, carries the lifecycle status "Active (legacy)". That status means you can still call it today, but Anthropic suggests that developers consider migrating to Claude Sonnet 5.6.

You have time if you stay put. The retirement commitment for Claude Sonnet 5.5 is "not sooner than September 28, 2027", one year after its release. Read that date as the earliest possible retirement, not a fixed shutdown day. Since your project is new, look at Claude Sonnet 5.6 first; Anthropic also publishes a migration guide covering what changes when moving from Claude Sonnet 5.5 to Claude Sonnet 5.6.